Nikhil maintains an open-source library with many outside contributors. He sees short explanatory comments from Claude on some pull requests that got no review, and he wants to know what triggers them.

They are tip comments, which Claude Code Review posts when no review starts. With **Show tips on pull requests** on, which is the default, Claude posts one in four cases:

* The repository is set to Manual. The tip explains how to request a review with a comment.
* The pull request comes from a fork. The tip says that a maintainer can request the review.
* A bot comments `@claude review`, or someone without write access comments it on someone else's pull request. The tip explains who can request a review.
* The GitHub organization isn't linked to the Claude organization. The tip says that reviews are paused and how to link it.